**Q: I lead a security team, and my developers worry that every control will slow them down. At a high level, how did Anthropic secure its development process without stalling it?**

In his July 21, 2026 article, Anthropic Deputy CISO Jason Clinton lists four overarching strategies that the company deployed to secure its software development lifecycle without significantly throttling development velocity:

1. Shifting security left and fully integrating it with the code development stage.
2. Using hard access and identity boundaries to contain the blast radius.
3. Combining automated deterministic and agentic reviews, both before and after production.
4. Inserting humans in the loop at the highest-leverage points.

Clinton adds that the principles behind the processes are more enduring, since security teams must reexamine, and often reinvent, their processes as model capabilities evolve.